Denise coordinates professional development for a mid-sized school district. Her superintendent has asked her to lead a session on using AI well for elementary and high school teachers, and she has started pasting articles and half-finished slides into a folder, unsure how to turn them into a workshop.

Claude Academy has a course built for this job: "AI Fluency for pK-12: Train the Trainer." Its Train the Trainer kit collects, in one place, everything a facilitator needs to run an AI Fluency session for pK-12 educators. Denise doesn't have to assemble materials from scattered places, because the kit's pieces come ready to use. The estimated time to review the kit is about 10 minutes, so she can look it over between meetings and then plan her session around it.